**Checking Claude's work without leaving VS Code**

*I've been doing code review for years and I want eyes on what an assistant intends and what it changes. With Claude Code in VS Code, where does that review happen?*

Right in the editor. The Claude Code extension for VS Code lets you review both Claude's plans and its edits there, alongside your files.

Reviewing is separate from approving in advance, so check the permission mode. On v2.1.283 or later, conversations begin in auto mode by default, and an edit you request is made without a prompt. In Manual mode, you approve each edit before Claude applies it, which is probably what you want.